No Python installation is required on the host, because the SDK is packaged inside the Docker image. What the host does need is Docker, `jq`, and version 2.0 or later of the `ant` CLI (available through `brew install anthropics/tap/ant`), along with credentials from running `ant auth login` once or from exporting `ANTHROPIC_API_KEY`. Those are the requirements for running the docker-memory self-hosted sandbox demo in Anthropic's claude-quickstarts repository.